People read the reply, and a document that exists only on disk has gone unseen and unchecked. Root-cause documents in Claude for Manufacturing therefore appear complete in the reply itself, with a Word or Excel copy allowed as an extra and `.txt` ruled out. Two related rules apply: Claude asks whose name goes on an approval rather than reading it from the account, and it saves and summarises records passed to other skills instead of pasting raw YAML. These output rules are stated in the plugin's `root-cause-capa` skill.